A product manager at a small software company needs somewhere to record a walkthrough of a new feature, a short tutorial for customers, and a weekly update in which she speaks straight to the camera. She would like one tool for all three.

Tella covers those cases. It is a tool for recording and sharing videos, and the kinds it names are screen recordings, demos, tutorials and talking-head videos. Tella's listing in the Claude marketplace calls it "the easiest way to record and share great-looking videos," which is the listing's own claim. The same listing offers a Tella connector for Claude, added through its "Add to Claude" link, so the videos she keeps in Tella can then be edited and managed by chatting with Claude.